Agent Skills are stable on four platforms. Three of them are the Claude API, Claude Platform on AWS, and Claude Models on Google Cloud (Anthropic managed). The fourth is Microsoft Foundry, where the feature applies only to deployments hosted on Anthropic and the endpoint `GET /v1/skills/{skill_id}/versions/{version}/content` is unsupported. Skills are modular packages of instructions, metadata and optional resources that extend Claude's functionality.